**CRM object paths in the Zoom Revenue Accelerator API**

`/zra/crm/accounts`, `/zra/crm/contacts`, `/zra/crm/deals` and `/zra/crm/leads` are the four CRM object paths of the Zoom Revenue Accelerator API, one for each object type. All four accept the same two methods: GET retrieves the records of that type, and POST bulk imports them. The paths are relative to the base URL `https://api.zoom.us/v2` and appear in the endpoint inventory of the partner-built Zoom plugin in anthropics/knowledge-work-plugins.